**Our repo's `.claude/settings.json` sets `defaultMode` to `plan`, but VS Code ignores it. Bug?**

That is expected. When choosing the starting permission mode, the Claude Code VS Code extension never reads a project's `.claude/settings.json` or `.claude/settings.local.json`. Your project value does apply to sessions you start in a terminal, which honor every project-level `permissions.defaultMode` value except `auto` and `bypassPermissions`.

For VS Code, set the mode somewhere the extension looks. The most direct option is `claudeCode.initialPermissionMode` in your VS Code user or remote settings, which accepts `plan` and takes priority over everything else. The extension can also use `permissions.defaultMode` from `~/.claude/settings.json` or managed settings, but only when that setting is unset, you haven't left a remembered Manual, Accept edits, or Auto pick in the mode indicator, and `claudeCode.claudeProcessWrapper` isn't set.